Claude in Claude Code Desktop has a specific limit on an Apple Vision Pro simulator shown in the iOS Simulator pane, which is in public beta on macOS. It can tap and type in your visionOS app, but it can't look around or move through the simulated room. When the app's window is out of view, use the pane's **Look** or **Move** pad, the mouse, or the keyboard until you can see the window, and then ask Claude to check the app.